# Decision guide: where is your MCP App failing?

An MCP App is an interface displayed with an MCP tool call in Claude. A visible tool call tells you little about its health, because the call usually still appears in the conversation when the app fails to render or load. Use the surface and the payload size to choose your next step.

**You see the failure in Claude Desktop.** Inspect the running app with Claude Desktop's browser Developer Tools.

**You see the failure on an iPhone or iPad.** The Claude iOS app hosts the MCP App in a `WKWebView`. Connect the device to a Mac and use Safari's Web Inspector. The Claude web view shows up beneath the device in Safari's **Develop** menu, and the console, network panel and element inspector work there as they do on desktop.

**The app fails only when the tool returns a lot of data, in claude.ai or Claude Desktop.** Measure the tool result. If it is above approximately 150,000 characters while Claude's code execution sandbox is active, the result goes to the sandbox filesystem rather than inline into the conversation. Your app is handed a file pointer in place of the structured content it expects, so it never hydrates with its data. The fix is a smaller initial result.

**You are sizing tool output for Claude Code.** Do not apply the character threshold there, since it is specific to claude.ai and Claude Desktop. Claude Code has a separate default limit of 25,000 tokens, which you configure through `MAX_MCP_OUTPUT_TOKENS`.